**Referring to a tool without knowing which one the user has**

One person may track projects in Asana, another in Linear, a third in Jira, and a fourth in some other tracker that offers an MCP server (the connector that links a tool to a plugin). To cover all of them with one wording, the productivity plugin in anthropics/knowledge-work-plugins writes the category rather than the product:

```
~~project tracker
```

That string means whichever project tracker the user connects. The general form of this placeholder, as it appears across the plugin's files, is `~~category`.